A JWT's claims sit in the second of its dot-separated segments, encoded as base64url. Reading them from the Idira Secure Workload Access JWT-SVID that spiffe-helper stores for Claude API Workload Identity Federation means extracting that segment, turning `-` into `+` and `_` into `/`, decoding it and parsing the result. The token is a live credential that must not be pasted into a web-based decoder, so do the work locally with `jq`:

```bash
jq -rR 'split(".")[1] | gsub("-";"+") | gsub("_";"/") | @base64d | fromjson
 | {iss, sub, aud, lifetime: (.exp - .iat)}' "$ANTHROPIC_IDENTITY_TOKEN_FILE"
```